A maintainer juggling several release branches notices that her notes for the AI assistant are current on one branch and stale on the others. Brendan MacLean of the MacCoss Lab keeps such material apart from the code. He moved all AI context for Skyline, the lab's protein analysis software, into its own repository, pwiz-ai, separate from the codebase. His reasons: context grows at a different speed than the code, and it applies to all branches and time points. Keeping it inside the code repository was becoming limiting. A separate repository is not required, though. Anthropic's article on his Claude Code work calls keeping context in the same repo a valid alternative, and says what matters is that the context is versioned, maintained and available when needed.